**I have a pile of raw findings from a Claude agent. What exactly does the cookbook's triage stage do with them?**

Triage in the Claude Cookbook vulnerability detection agent is a fresh `query()` call in the Python Claude Agent SDK. It re-reads the code, checks each finding against the actual lines, and merges duplicates that share a root cause. It also derives severity from reachability across the trust boundaries listed in the threat model written earlier in the pipeline. The prompt opens with these instructions:

```
Triage these findings against the source in this directory and the threat model
below. For each: verify it is real (cite the line), derive severity from
reachability across the trust boundaries in the threat model, and collapse
duplicates by root cause.
```

The threat model and the raw findings follow in the same prompt.